The summer run is over, and a community theatre's volunteer developer wants to remove the Claude agent and sandbox that helped with rehearsal schedules. He types `terraform destroy`, and the command stops with an error.

Nothing is broken. In the Anthropic Terraform provider (in beta), deletion protection is on by default, and `terraform destroy` halts with an error until it has been turned off. Removal takes two steps, in order.

First, he adds this argument to each resource block, meaning both the `anthropic_beta_agent` and the `anthropic_beta_environment`:

```hcl
deletion_protection = false
```

Then he applies that edit before destroying:

```bash
terraform apply
terraform destroy
```

The apply is the step that is easy to skip, and it comes between editing the file and destroying. The final `terraform destroy` deletes the environment and archives the agent.